**`constraints/iam.allowedPolicyMemberDomains` and CMEK**

`constraints/iam.allowedPolicyMemberDomains` is the Google Cloud constraint for domain restricted sharing. When a Google Cloud organization enforces it, the constraint blocks the grant to Anthropic's service account, which customer-managed encryption keys (CMEK) with Google Cloud KMS require. There are two fixes: add a project-level exception, or allow Anthropic's Cloud Identity customer ID. To get that ID, contact Anthropic.